**Sealed Safety Data and Enterprise Frontier Safeguards**

Sealed Safety Data means the encrypted copies of your prompts and responses under Enterprise Frontier Safeguards, and it is written to storage that you own. Enterprise Frontier Safeguards is the Messages API feature that provides Zero Data Retention (ZDR) for eligible organizations using Claude's most capable models. Anthropic Human Review is always off, so your own team reviews the cases that automated safety monitoring flags. The Safety Cases API lets your tools list Safety Cases, read their flagged messages and send your team's response. An approved company can offer the safeguards to its own eligible customers.